**I enabled progress updates on the Claude Messages API hoping to show users Claude's reasoning, plus some status text while it thinks. Did I pick the wrong feature?**

For those two goals, yes. Progress updates are notes written between tool calls, and the beta setting that shows them (`thinking.display` set to `"updates"`, with the `thinking-display-updates-2026-08-18` beta, on supported models such as Claude Opus 5.5) leaves the reasoning blocks empty.

When you want the reasoning visible too, show a summary of the thinking. When you want a status line during the time Claude is thinking, use thinking titles. Progress updates fit a different need: a status line for each tool-calling step, with no reasoning displayed.